Forgetting the workspace header on a single call is enough to make a Claude API request fail when the Developer API key is scoped to the organization. Python developers can remove that risk by attaching the ID when the client is built, after which all of the client's requests include `anthropic-workspace-id`. The Claude Python SDK constructor takes it through `default_headers`:

```python
workspace_client = Anthropic(
    default_headers={"anthropic-workspace-id": "wrkspc_01AbCdEfGhJkLmNpQrStUvWx"},
)
```